**Q: I've contributed to other open source projects where core devs just push to main. What can MCP Core Maintainers do, and do they skip review like that?**

They have broad powers, but they don't get a separate workflow. Core Maintainers of the Model Context Protocol have admin access to all MCP repositories, yet they use the same pull-request process as outside contributors.

Their job is to steer the MCP specification and the project's overall direction. To do that they can:

- veto a Maintainer's decision, which takes a majority vote
- resolve disputes
- appoint or remove Maintainers, the people who steward areas such as SDKs, documentation or Working Groups

Above them sit the Lead Maintainers, who can veto Core Maintainer decisions.